A supply planner at a furniture wholesaler needs figures that live in several different data systems, and her company already reaches those systems through Starburst. She wants to ask Claude about that data directly and have it fetch the rows, without first exporting files from each system.

The Starburst plugin, listed in the Claude marketplace on claude.com, is meant for this job. Its tagline reads "Securely retrieve data from your federated data sources," where federated means that separate sources are reached together. The plugin works through the Starburst MCP server, the component that gives Claude a secure, read-only SQL tool for querying Starburst catalogs.

To set it up, the planner opens the Starburst page in the marketplace, at https://claude.com/marketplace/plugins/starburst, and selects "Add to Claude," a link that opens in a new tab.